**Q: When I fetch a service account by ID from the Claude API, do I get a list back or a single thing? I'm writing the parsing code now.**

You get a single object. The Get Service Account endpoint, `GET /v1/organizations/service_accounts/{service_account_id}`, is one of the beta organization endpoints and returns a `BetaServiceAccount` object. That object represents a named non-human identity within the caller's organization. In the example 200 response, it arrives as one JSON object with fields such as `id`, `name` and `type` at the top level, where `type` is `"service_account"`. To receive it, authenticate with an OAuth access token that has the `org:admin` scope, since the endpoint does not accept Admin API keys.